Cache diagnostics results are not hit-or-miss indicators. This Claude API feature compares the structure of a request with the structure of the previous one, and the comparison is independent of whether the prompt cache was actually hit. A report of no divergence therefore does not prove that cached tokens were read. To see the whole picture, read the response's `diagnostics` value together with `usage.cache_read_input_tokens`, the usage field that drops to zero when nothing is read from the cache.